The Retrieve Message Batch results endpoint of the Claude API (`GET /v1/messages/batches/{message_batch_id}/results`) lists three request headers, and each is marked optional. `anthropic-version` takes a string, for example `2026-10-21`. `anthropic-beta` takes an array of `AnthropicBeta` values. `anthropic-workspace-id` takes a string. The Message Batch ID is not among the headers, since it travels in the URL path as `message_batch_id`.